While debugging a parcel-tracking agent, a developer has it print the variable that should hold the courier service's key. The output is a stand-in string, and the developer suspects the key was saved incorrectly.

That output is expected in Claude Managed Agents. An API key supplied as an `environment_variable` credential is substituted at egress, meaning the real value is swapped in as the request leaves. Inside the sandbox, the container where the agent's tools execute, only a placeholder is visible.

Reading the stored value back is not a way to check it either, because credentials on the platform are write-only. The credential gets exercised in a smoke test instead: start a test session and have the agent call the courier service. The courier's host also has to be reachable under the environment's networking choice.